**Announcement to staff: you now have your own login for the agent server**

Hello all,

Starting this week, you call our self-hosted Claude Managed Agents server with a token from the company's OpenID Connect (OIDC) identity provider. Your groups determine your role, and most of you have the `user` role. Here is what to expect.

*Your work is yours.* The agents, skills, sessions, vaults, and memory stores that you create are visible and editable to you. Callers with the `admin` role, and the server API key, also see and change everything. Colleagues with `user` or `developer` can't see your resources.

*Sending a colleague an ID won't help.* Neither `user` nor `developer` can share a resource with another caller or with a group. If a teammate requests your agent's ID, the server responds as though the ID were unknown.

*Older resources are out of view.* Whatever we built with the shared server API key before single sign-on doesn't appear in your lists.

*Environments are managed centrally.* You can list them, read them, and run sessions in them. Ask an administrator when you need one created, changed, or deleted, or when you need a key for one.

*Why not `developer` for every engineer?* The two roles reach these resources identically. They differ because our server forwards some session metadata to other services, something a server can do in request headers or agent tokens. A `developer` may put any value in a forwarded key, and the services on the other end might depend on it. We grant that role only to people we trust to pick those values. Setting a forwarded key as a `user` returns a `403` error.